Misreading the spending cap is easy when you first open the Field monitor quickstart for Claude Managed Agents: the number 500 looks like five hundred dollars, but the deployment is limited to five. Budget amounts in Managed Agents are expressed in cents and quoted as strings. In compact YAML the setting reads:

```yaml
budget: {type: limit, max_list_cost: {currency: USD, amount: "500"}}
```

The field that holds the cents is `amount`, nested in `max_list_cost` under the deployment's `budget` key.